An identifier, two timestamps, a name, a list of role IDs, a source type and an object type make up the sample success body (HTTP 200) for creating an RBAC Group through the Claude API. Their JSON keys are `id`, `created_at`, `updated_at`, `name`, `role_ids`, `source_type` and `type`, the last holding `"rbac_group"`. This body comes from Create RBAC Group, the beta `POST /v1/organizations/rbac_groups` endpoint that only Claude Enterprise organizations can use.